Fatima runs Agent SDK workers that call a vendor's command-line utility. The utility connects straight to the internet no matter how she sets `HTTP_PROXY` and `HTTPS_PROXY`, so its requests never get credentials from her proxy.

Two techniques cover tools that ignore those variables in a Claude Code or Agent SDK deployment. She can use proxychains, which intercepts the program's network calls. Or she can configure iptables to redirect outbound traffic to a transparent proxy, a proxy that captures connections at the network level so the client needs no settings.

Neither technique opens encrypted traffic. Their only job is making sure the connection arrives at the proxy. To inject credentials into HTTPS requests, Fatima still needs a TLS-terminating proxy, which decrypts and re-encrypts the traffic, and its CA certificate must still be installed in the agent's trust store.